An older Zoom app that needs account-wide access depends on the admin role, and one that works in a master-sub account setup depends on the account owner. An app that reaches only one person's data sits at the user level. These cases correspond to the admin-level, master-level and user-level tiers of Zoom's legacy OAuth permissions. The zoom-oauth skill in the Zoom plugin for Claude (anthropics/knowledge-work-plugins) calls them the three levels of classic scopes.